**At what point does my MCP client need to save the authorization server's issuer, and where should it keep it?**

Save it before you redirect the user-agent (the browser). The Model Context Protocol authorization specification, version 2026-07-28, says the client MUST take the `issuer` value from the validated metadata document of the authorization server it selected. That value goes into the same per-request record that holds the PKCE code verifier, along with the `state` value if you use one. When the authorization response comes back, its `iss` parameter is checked against this recorded issuer. The check is only as trustworthy as the stored value: if the expected issuer came from an unvalidated source, comparing `iss` against it gives no protection.